**We use message threads now and want batches later. Anything different about resuming there?**

Yes. Resumable Messages, the Claude API beta for continuing an unfinished turn with a resumption token, has special rules when you combine it with message threads, the Message Batches API, tools or the SDK. Check the rules for each combination before you ship it.

Threads give a concrete example. If a turn on a thread has no usable token, send the full conversation in a new create request, unless you only add a `user` message. Do the same when that request returns `thread_not_found`. A continue request from a paused response on a thread, with no token and empty `messages`, fails with `resumption_token_required`. Error codes that start with `thread_` have their own fixes, separate from the `resumption_` codes.